Finding the spot where a prompt prefix differs from one Claude request to the next is how a prompt cache miss gets explained. A developer does not have to line up the two prompts by hand. Claude Platform can compare the request with the one you sent before it and report the place where the prefix changed. The feature that performs this comparison is called cache diagnostics.